Sprint planning at a library-catalog assistant company stalls on one ticket: "Our old US-only arrangement with Anthropic was replaced. Estimate the rework." The organization had opted out of global routing so that Claude inference stayed in the US.

The estimate is zero. For organizations with that legacy opt-out, Claude Platform migrated the workspace automatically to its data residency controls, with these values:

* `allowed_inference_geos: ["us"]`, the list of geographies the workspace may use
* `default_inference_geo: "us"`, the geography used when a request omits `inference_geo`

No code changes are needed. Every API request made with a key from that workspace still runs on US-based infrastructure, and the organization's existing data residency requirements are now enforced through these geo controls. Anyone who wants to see the values can open `platform.claude.com/data-controls/residency` in the Claude Console and select the workspace.